In an example 200 response to a workspace rate-limit update on the Claude API, each item of the `limits` array has `org_limit`, `source` (such as `{"type": "workspace"}`), `type` and `value`. A `group` object gives an `id`, a `display_name` and a `type` such as `"model_group"`. The remaining fields are a `models` array of strings, `rate_limit_id`, `workspace_id` and `type: "workspace_rate_limit"`. The endpoint that returns this body is Set Workspace Rate Limits, `POST /v1/organizations/workspaces/{workspace_id}/rate_limits/{rate_limit_id}`.